A help-desk manager facing 800 new Claude Enterprise users wanted to know how accounts would get created. Claude Enterprise offers two provisioning paths, and both run through the company's identity provider, which is set up as a prerequisite.

Just-in-time (JIT) provisioning creates a member the first time that person signs in. Directory sync (SCIM) works ahead of time, pushing members and their group memberships from the company directory into the organization. The practical difference is timing and groups: JIT alone doesn't sync groups, so they are built by hand, while SCIM carries them over. Single sign-on must be in place for the organization before either path is turned on. Wanting teams already sorted on launch day, he chose SCIM.